Before shutting down a finished project's Claude Platform workspace, check what still depends on its keys. Archiving has no undo, and within seconds all Developer API keys created for that workspace are archived along with it. Once nothing relies on them, authenticate with Admin API credentials and pass the workspace ID in Python:

```python
import anthropic

client = anthropic.Anthropic()
archived = client.organization.workspaces.archive("wrkspc_01JwQvzr7rXLA5AGx3HKfFUJ")
print(archived.id, archived.archived_at)
```

The Anthropic SDK method is `client.organization.workspaces.archive`, and its result reports the workspace's `id` and `archived_at`.